A vendor sells a document-conversion agent that each customer hosts on its preferred cloud. Conversions take minutes, and the vendor wants the same keep-talking-while-it-runs behavior everywhere.

Async tools on the Messages API cover this: the app answers a slow call with a `tool_result` marked `status: "running"` and sends the outcome later. The feature is stable on the Claude API, Amazon Bedrock, Claude Platform on AWS, Microsoft Foundry, and Claude Models on Google Cloud in both its Anthropic managed and Google managed forms. Amazon Bedrock (bedrock-runtime) is stable too, with two limits. Requests must go through InvokeModel, since Converse isn't supported, and the feature isn't available in AWS GovCloud. Supported models differ by platform, so the vendor checks its chosen model, such as Claude Opus 5.5, for each one.